**The form I'm filling has "Yes □ No □" printed on it and no real form fields. How do I tick a box with the research-agent demo's PDF skill?**

Add an entry to `form_fields` in `fields.json` and aim it carefully. FORMS.md in the research-agent PDF skill (anthropics/claude-agent-sdk-demos) says the `entry_bounding_box` must target the small checkbox square and not the label text. The `label_bounding_box` covers the label, such as "Yes". Setting the `entry_text` text to "X" checks the box. Its example is an over-18 checkbox on page 2:

```
{
  "page_number": 2,
  "description": "Checkbox that should be checked if the user is over 18",
  "entry_bounding_box": [140, 525, 155, 540],
  "field_label": "Yes",
  "label_bounding_box": [100, 525, 132, 540],
  "entry_text": {
    "text": "X",
  }
}
```